A yoga studio chain has a booking site whose Ruby backend writes class descriptions with Claude, and a newer TypeScript service that answers member questions. The lead developer wants both to log and time their Claude traffic in the same way.

The Anthropic SDK offers middleware in both languages: code that runs before a request is sent and after its response arrives. Registration looks identical. In the TypeScript SDK and in the Ruby SDK, several middleware are passed when the client is created, as `middleware: [first, second]`.

The forwarding step is where the two differ. A TypeScript middleware hands the request to the next handler with `next(request)`. A Ruby middleware does it with `call_next.call(request)`. The next handler is the following middleware, or for the last one, the step that sends the request with the HTTP client. In either language, return that call's response or a replacement.